`content_sha256` on a Claude API memory object (beta) is the SHA-256 digest of the memory's UTF-8 `content` bytes, written as 64 lowercase hex characters. The server applies no normalization before hashing, so a client can compute the same hash locally. The value serves two uses: staleness checks, and the value of a `content_sha256` precondition when the memory is updated.